# Review notes on a team runbook for Claude Desktop SSH failures

The draft entry tells developers what to do when a Claude Desktop SSH session, which runs Claude Code on a remote machine, fails to connect or stops:

```text
1. Click "Show Logs in Finder".
2. Find ssh.log.
3. Post the logs to the build-server owner.
```

**Step 1 works only on macOS and omits the menu.** The item sits under **Help > Troubleshooting** in Claude Desktop, and its label depends on the system. macOS shows **Show Logs in Finder**, Windows shows **Show Logs in File Explorer**, and Linux shows **Show Logs in File Manager**.

**Step 2 doesn't say what the file is or where it lands.** `ssh.log` is Desktop's record of its SSH connections. Selecting the menu item saves Desktop's logs as a zip file in the Downloads folder.

**A review step is missing.** The files can include names and other details from the developer's environment, so the developer should look through them before anything is sent.

**Step 3 lacks context.** The recipient, whoever manages the remote machine, may find no host name in the logs. The message has to say which host failed and when.

Suggested revision:

```text
1. In Claude Desktop, open Help > Troubleshooting and select
   Show Logs in Finder (macOS), Show Logs in File Explorer (Windows),
   or Show Logs in File Manager (Linux).
2. Open the zip file in Downloads. It holds ssh.log.
3. Look through the files for names and environment details.
4. Send the zip file to the person who manages the remote machine,
   with the host that failed and the time it failed.
```